An aquarium-care Q&A app wants a small function that turns any Claude reply into a dollar amount for its admin screen. With the Anthropic Python SDK, everything needed is in `response.usage`. Writes to the prompt cache are split by duration under `usage.cache_creation`, which may be absent, so both counts fall back to 0. The cache-read count falls back the same way.

```python
# Claude Opus 5.5 list prices, per million tokens
INPUT, CACHE_READ, OUTPUT = 4.00, 0.20, 20.00

def request_cost(response):
    usage = response.usage
    cache_writes = usage.cache_creation
    w1h = cache_writes.ephemeral_1h_input_tokens if cache_writes else 0
    w5m = cache_writes.ephemeral_5m_input_tokens if cache_writes else 0
    return (
        usage.input_tokens * INPUT
        + w1h * INPUT * 2.0
        + w5m * INPUT * 1.25
        + (usage.cache_read_input_tokens or 0) * CACHE_READ
        + usage.output_tokens * OUTPUT
    ) / 1_000_000
```

The division by `1_000_000` is there because prices are quoted per million tokens. For another model, replace all three constants, since the cache-read multiplier differs by model.